**Get Bundle Target: sample 200 response**

Get Bundle Target, a beta Claude Tag endpoint of the Claude API, answers a successful request with status 200 and a JSON object. For a Bundle attached to a Slack channel, the example body has four fields: `id`, the timestamp `created_at`, `slack_channel_id`, and `type` with the value `"slack_channel"`.

```json
{
  "id": "id",
  "created_at": "2019-12-27T18:11:19.117Z",
  "slack_channel_id": "slack_channel_id",
  "type": "slack_channel"
}
```